**What counts as a separator between two results for one async tool call? I figured a fresh entry in the `messages` array would do.**

Only a response from Claude separates them. With async tools on the Messages API, one call can receive several `tool_result` blocks under the same `tool_use_id`: a first one with `status: "running"`, then late results. Any two of them need Claude's response in between. A fresh `user` entry fails to provide that because the API merges consecutive `user` messages, so both results end up in what it treats as one message.

For a backup job, the order is: send the running result, receive Claude's response, and only then put the next result for that job in the `user` message that follows.